**Putting Claude Desktop back on MDM or bootstrap delivery**

When a fleet that moved to the Enterprise Admin Console should take its configuration from MDM or a bootstrap server again, the earlier profile is the starting point. The switch happens the next time Claude Desktop launches on each device, provided the deployed profile carries two settings: `deploymentMode` with the value `3p`, and `disableDeploymentModeChooser` with the value `true`. Dropping every key that restricts the deployment mode later undoes the return on version 2.37337.0 and newer, where the console's configuration comes back at the following launch.